**A later `compaction` block as the start of a new thread**

A later `compaction` block is what lets a Claude Messages API conversation return to a message thread (beta, `message-threads-2026-08-12`). This applies to a conversation using the `compact_20260112` edit that left its thread because an async tool call was running at an earlier block. The later block qualifies only if it has a summary and no call is running at it. One condition without the other is not enough. Until such a block appears, requests omit `thread`. Once it does, start the next thread from that block alone.